**Q: Is the Claude apps gateway Bedrock-only? We aren't an AWS shop.**

No. The quickstart setup uses Amazon Bedrock, but the Claude apps gateway accepts other model upstreams. An upstream is the provider to which the gateway forwards Claude Code's inference requests. Before you start, have one of these in place:

- Amazon Bedrock credentials
- Claude Platform on AWS credentials
- Google Cloud credentials
- a Microsoft Foundry resource
- an Anthropic API key

The gateway holds this credential in your infrastructure. Developers sign in through your corporate identity provider and don't hold API keys or cloud credentials themselves. To move away from Bedrock, swap the `upstreams` block in the gateway's `gateway.yaml` configuration file.